**Q: I assumed an urgent lead in speed-to-lead gets its own special reply format. Is that how it works?**

A: No. The speed-to-lead skill in Anthropic's Small Business plugin gives Hot leads the same reply structure as Qualified leads, which get the standard reply. Two things change: a human is told immediately, and the ask becomes more direct.

The human hears about it through a routing message to the business owner, which ends with one instruction rather than a summary or a set of options. The skill's example:

```
🔥 HOT — Marcus Ilo, Corwin & Bay Management
No cooling, 40,000 sq ft commercial floor, needs same day.
9 buildings, existing portfolio-sized prospect.
I replied saying you'd call in the next few minutes.
→ Call 503-555-0142 now.
```